A developer auditing a large product catalog uses one limit for parallel helpers. Set low, it prevents the agent from planning the whole job. Set high, everything starts at once.

Anthropic's orchestration mode example for the Claude API, where the model fans work out to subagents through a tool named Workflow, separates the two concerns. The Python constants are:

```python
MAX_CONCURRENT = 10
MAX_TOTAL_SUBTASKS = 2 if DOC_TEST_MODE else 200
```

`MAX_CONCURRENT` bounds the number of subagents running simultaneously. `MAX_TOTAL_SUBTASKS` bounds the number the model may queue in one Workflow call, which is 200 in a normal run (`DOC_TEST_MODE` is a testing switch that stays unset). With both caps, the model can lay out a long backlog while only ten subagents work at a time. The PHP port runs sequentially and ignores `MAX_CONCURRENT`. The mode itself needs a model and platform supporting mid-conversation system messages.